When a freelancer handed over a bike-shop repair-estimate bot, the Google Cloud project came with it. The new owner's developer tries to connect that project to her company's Anthropic organization so that Claude requests can be attributed to individual shops, and the attempt is refused.

The freelancer had already linked the project to his own organization for user profiles, the records whose IDs identify end customers on requests. The Verification Portal refuses a Google Cloud project that's already linked to another organization, so it can't be linked to a second one there. The same holds for an AWS account used with Amazon Bedrock.

She can't unlink the project herself. Moving the link requires contacting her Anthropic account team. Until the project is linked to the organization that creates her user profiles, she shouldn't send their IDs from it to Claude Models on Google Cloud (Google managed).